Polling is how you detect that an enforcement action (Anthropic's restriction or ban on a Claude Platform user profile) has opened or ended, since no webhook events are sent for these changes. List your user profiles at regular intervals, then compare `enforcement_status` and `enforcement_actions` against the previous run. If a profile vanishes from the list filtered to restricted and banned profiles, it either shows no open action or has been deleted. On Claude Platform on AWS, these fields don't always report actions.